For a hobby project that tracks houseplants, Daniel wants a small leaf picture to appear next to his server's watering tool. He has nowhere to host image files and wonders whether the picture can travel inside the message itself.

It can. The Model Context Protocol (MCP) specification, version 2026-07-28, lets servers attach `icons`, an array of `Icon` objects, and each `Icon` has a required `src` field holding a URI. That URI takes one of two forms: an HTTP/HTTPS URL pointing to an image file, or a data URI with base64-encoded image data. Daniel can encode the leaf as base64 and place it in a `data:` URI.

If he later hosts the file, he should serve it over HTTPS. Although `src` is described as allowing HTTP URLs, consumers of icon metadata must ensure for security that the icon URI is an HTTPS or `data:` URI.